`/research-start [issue]` is a command in Claude for Law School Clinics, a plugin in Anthropic's anthropics/claude-for-legal repository. For a given issue, it produces a research roadmap made up of statutes, case law areas and Westlaw search terms. The README warns that the results are "Leads, not authoritative citations" and that students verify everything the command returns.